**Q: Which runtime and which model for the riv2025 long-horizon coding agent demo?**

The harness, meaning the system that runs the agent in anthropics/riv2025-long-horizon-coding-agent-demo, uses AWS Bedrock AgentCore as its container runtime, on Graviton (ARM64). Agent orchestration is written in Python 3.12 with the `claude-agent-sdk` and `bedrock-agentcore` packages. The model is reached through Amazon Bedrock under this identifier:

```
us.anthropic.claude-opus-4-6-v1
```

In keeping with the Graviton runtime, the repository's `Dockerfile` is an ARM64 container definition. These choices come from the project as built for the AWS re:Invent 2025 demo; the repository is archived and will receive no further updates.